**Onboarding memo: how our team handles prompts for Claude Opus 5.6**

Welcome. Our support assistant calls the Claude API directly, and many of us also use Claude Code day to day. Please learn these four rules before touching a prompt.

**Existing prompts stay unless there is evidence.** What we ran on Claude Opus 5.5 carries over to Claude Opus 5.6. A change is justified only when you have seen a behavior that Anthropic's Prompting Claude Opus 5.6 guide describes. If you inherit a prompt written for a model older than Claude Opus 5.5, read Prompting Claude Opus 5.5 before anything else.

**The suggested prompt text is for our application.** Those patterns target applications that call the API directly. Claude Code assembles its own requests and prompts, so you don't need to paste the suggested text into Claude Code.

**Claude Code can do the editing.** It can update our application's prompts for `claude-opus-5-6` through its `/claude-api` command:

```text
/claude-api update my prompts for claude-opus-5-6 using https://platform.claude.com/docs/en/build-with-claude/prompt-engineering/prompting-claude-opus-5-6. Only fix behavior that I confirm.
```

The last sentence asks it to fix only the behaviors you confirm, which matches our first rule.

**A new system prompt ships to new conversations only.** Swapping the system prompt of a Claude Opus 5.6 conversation that has already started can fail the API's prefix check, and the request then returns a 400 error. When a customer's open conversation needs the new instructions, add them in a new message and leave its system prompt as it was.